A developer at a sales-coaching startup wants her software to listen to customer calls on Zoom and analyze them as they happen. Her team would prefer not to have an automated participant join each call.

Zoom RTMS (Realtime Media Streams) fits this need. The Zoom plugin for Claude, kept at `partner-built/zoom-plugin` in Anthropic's knowledge-work-plugins GitHub repository, includes a use-case page titled "Real-Time Media Streams". That page describes RTMS as WebSocket-based access to live meeting media: audio, video, transcripts, chat and screen share. It names four purposes, which are real-time AI processing, transcription, analysis and recording, and it stresses that all of this works "without meeting bots". For the coaching tool, the call's media would arrive over a WebSocket connection while the meeting is still running, with no bot in the call.